**Q: We're still on Claude Opus 4.7 and 4.8 for a few agents. If we give them the advisor tool, what can we pair them with? Are any Sonnet models allowed?**

Two Sonnet models are allowed. The Claude API's advisor tool (beta) lets an executor, the model running the task, consult an advisor model. As executors, `claude-opus-4-8` and `claude-opus-4-7` share a list of 13 advisors:

- Claude Mythos 5.2, 5.1 and 5
- Claude Fable 5.2, 5.1 and 5
- Claude Opus 5.6, 5.5, 5, 4.8 and 4.7
- Claude Sonnet 5.6 and 5.5

Opus 4.7 and Opus 4.8 can thus advise each other. Claude Sonnet 5, Claude Haiku 5.5 and Claude Opus 4.6 are invalid for both executors and produce a `400 invalid_request_error`.